A table of raw specs still leaves the shopper to work out which product comes out ahead. More useful is a document with the winner of each row highlighted, such as the lightest weight or the longest battery life, plus a short recommendation that sums up the result. That is the output of a product comparison in Claude in Chrome, the browser extension for paid plans: a Google Doc marking each category's winner, along with Claude's brief advice on which product to choose.